Two friends have just launched a small business renting out camping gear. Neither has ever tried to improve a website's position in search results, and they worry about picking a tool that is either too advanced for beginners or too basic to keep using a year from now.

OpenSEO, a plugin in the Claude marketplace on claude.com, speaks to both worries. Its listing describes it as "approachable for entrepreneurs doing SEO for the first time, but powerful to grow with you as you learn." SEO means search engine optimization. The description is the listing's own claim about the product: easy enough for first-time founders to start with, and capable enough to stay useful as their skills develop.

The founders can add OpenSEO to Claude through the "Add to Claude" link on that listing.